Daily ticket counts at a software company's support desk jump around so much that the team lead cannot tell whether volume is rising. Moving averages, which replace each day with the average of a trailing window of days, are how the statistical-analysis skill in Anthropic's Data Analyst plugin smooths such noise. It gives two Python lines:

```python
# 7-day moving average (good for daily data with weekly seasonality)
df['ma_7d'] = df['metric'].rolling(window=7, min_periods=1).mean()

# 28-day moving average (smooths weekly AND monthly patterns)
df['ma_28d'] = df['metric'].rolling(window=28, min_periods=1).mean()
```

The choice of window depends on the pattern to be smoothed. A 7-day window suits daily data with weekly seasonality, such as tickets that pile up every Monday. If the desk also sees a surge around monthly billing, the 28-day window fits better, since it smooths both weekly and monthly patterns.